Noor, a graduate student on a paid Claude plan, used to ask Claude dozens of short questions a day without trouble. This week she had Claude Cowork clean a dataset, run analyses, and build a spreadsheet, and her allowance drained much faster even though she typed only a few messages.

The number of messages isn't the whole picture. In Cowork, a multi-step task uses more of your usage than a quick question does, because every step Claude takes uses tokens. Tasks that run code, create files, or use your connected apps and browser all fall into this category. Noor's one request set off many such steps.

She can see where she stands by checking **Settings > Usage**, and tell Claude when a quick answer is enough.